Reorganizing cloud accounts, the engineer behind a used-book pricing assistant finds an encryption key that was switched off weeks ago. It looks dormant, so he considers wiping its material, figuring Anthropic's support could restore things if the key mattered.

Anthropic couldn't. With customer-managed encryption keys (CMEK), the key lives in your key management service (KMS), and Anthropic keeps no copy of it. Three KMS actions have the same result: deleting the key, scheduling it for deletion, and destroying its key material. In each case Anthropic can't recover the data the key protects and can't undo the action.

Being switched off is no safeguard. A key can move to the Deleted state from In use or from Unavailable, the state of a disabled key. Before destroying anything, he should check whether a Claude workspace uses the key; left merely disabled, it can still be re-enabled.